# README: an internal Python helper for streaming Claude's status lines

This module wraps thinking titles, the beta Messages API option that streams one-line descriptions of what Claude is working on as it thinks. It uses the Anthropic Python SDK's beta client and Claude Opus 5.6.

```python
client = anthropic.Anthropic()

def stream_with_titles(messages):
    with client.beta.messages.stream(
        model="claude-opus-5-6",
        max_tokens=16000,
        betas=["thinking-display-titles-2026-12-01"],
        thinking={"type": "adaptive", "display": "titles"},
        messages=messages,
    ) as stream:
        for event in stream:
            match event.type:
                case "thinking":
                    print(event.thinking, end="", flush=True)
                case "text":
                    print(event.text, end="", flush=True)
```

The `"thinking"` branch writes titles as they come in, and the `"text"` branch writes the answer.

## Scope

The helper applies to Messages API calls only. It has no counterpart for Managed Agents, where an agent lacks a `thinking` field and therefore has no display setting. Teams that run agents follow progress through session events.

## Conversation history

Callers that extend this code to keep a conversation must return `thinking` blocks exactly as received. Blocks that contain titles follow the same rules for sending thinking blocks back as any other `thinking` block.

## Cost

Each call is charged for its full thinking tokens, however little title text it prints.

## Platform and retention notes

The client above targets the Claude API. Thinking titles are also in beta on Amazon Bedrock, Claude Platform on AWS, Claude Models on Google Cloud (Anthropic managed and Google managed) and Microsoft Foundry. The feature is eligible for zero data retention, subject to restrictions on Covered Models.